The business-day roll-back appears in the Claude for Legal contributing guide as an example of behavior that a skill should carry itself. The case is a renewal cancel-by date that falls on a Sunday. According to the guide, that date should not land correctly on the user's calendar only because the user thought to ask about weekdays. The register schema and the skill's Mode 2 output should both have the roll-back built in.